**No interactive terminal: how to finish the chat step**

Claude Code, or another agent setting up self-hosted Claude Managed Agents on someone's behalf, may have no interactive terminal when it's time to chat with a session. That rules out `ant beta:sessions connect`, which needs one. The exchange is then split into two `ant` CLI calls. Sending the message is done with `ant beta:sessions:events send`, and the reply is read afterward with `ant beta:sessions:events list`.